During code review at a parking-reservation app, someone proposes moving all Claude calls into a separate Go file. The only reason given is that the existing file imports Amazon's `github.com/aws/aws-sdk-go-v2/aws`, and Anthropic's package ends in the same word.

The clash is real. The Anthropic Go SDK's package for Claude Platform on AWS, which is in beta, lives at `github.com/anthropics/anthropic-sdk-go/v2/aws`, so importing both leaves two packages called `aws`. An import alias settles it without rearranging files:

```go
import (
	anthropicaws "github.com/anthropics/anthropic-sdk-go/v2/aws"
	"github.com/aws/aws-sdk-go-v2/aws"
)
```

Amazon's package keeps the name `aws`, and Anthropic's is written `anthropicaws`. The client is then constructed with `anthropicaws.NewClient(ctx, cfg)`, where `cfg` is an `anthropicaws.ClientConfig` value.